Dmitri's progress dashboard counts four reports from a team of three specialist agents. The extra one comes from a sender called `anthropic.advisor`, which he never created.

That name belongs to the advisor in Claude Managed Agents (beta): a model, listed in the coordinator agent's `multiagent` roster as `{"type": "advisor", "model": ...}`, that the coordinator consults mid-turn. On the event stream, a consultation appears as a short-lived `anthropic.advisor` thread. Its guidance arrives as an `agent.thread_message_received` event, the same type that subagent reports use, so `from_agent_name` is what tells them apart. In the Anthropic Python SDK:

```python
BETAS = ["managed-agents-2026-04-01"]

with client.beta.sessions.events.stream(session.id, betas=BETAS) as stream:
    for ev in stream:
        if ev.type == "agent.thread_message_received":
            if ev.from_agent_name == "anthropic.advisor":
                print("[advice] advisor guidance received")
            else:
                print(f"[report] {ev.from_agent_name} returned")
        elif ev.type == "session.status_idle":
            break
```

With this check, his dashboard counts three subagent reports and shows the advice separately.